The Beginner level of Anthropic's Prompt Engineering Interactive Tutorial, a course on prompting Claude in the anthropics/courses GitHub repository, contains the first three of its 9 chapters. Chapter 1 is Basic Prompt Structure, Chapter 2 is Being Clear and Direct, and Chapter 3 is Assigning Roles. Each of them consists of a lesson and a set of exercises, and the Intermediate level follows.